An administrator who wants every prompt logged, or a particular tool call blocked, in Claude Desktop on 3P needs something that acts at fixed moments while a session is running. Hooks are the feature that does this. Users are able to add hooks themselves, so administrative control goes in both directions: rolling one hook out to all users, and switching off the user-added ones.